The lever shortlist in Claude API cost optimization is ordered by savings ceiling, the most that each cost-cutting change could save. Ceilings are worked out before any code is touched, for every lever that the token profile makes applicable. The report must keep estimated ceilings visibly different from measured ones, which is done through the unit: a dollar range labeled `measured`, a percentage of the current bill, or a relative bucket, depending on the data available.